**Code review question: a teammate switched us to the Claude SDK tool runner and deleted the code that tracked conversation history. Did we lose something?**

No, that deletion is expected. Managing conversation state is one of four things the tool runner, a beta helper in Anthropic's client SDKs, does automatically:

- It runs your tools when Claude calls them.
- It handles the request/response cycle.
- It manages conversation state.
- It provides type safety and validation.

Hand-written code for dispatching tool calls, returning tool results and tracking the conversation therefore becomes redundant. One exception is worth checking if the project is in TypeScript: tools defined with `betaTool()` and a JSON Schema do not have Claude's input validated at runtime, so any validation they need must stay inside their `run` function.